Yuki, a student, is trying the Claude Cookbook example that connects a Claude Agent SDK (Python) agent to GitHub. She has reached GitHub's token page and is stuck on the token types and permission choices, when all she wants is to look up a public repository.

The official GitHub MCP server, which gives the agent GitHub tools over the Model Context Protocol, needs a GitHub Personal Access Token. The easiest way to get the demo working is a "Fine-grained" token with the default options: public repos, no account permissions. The token goes in the `.env` file:

```
GITHUB_TOKEN="<token>"
```

The example loads that file with `load_dotenv(override=True)` and hands the value to the server under a different variable name, through the `env` entry of the server definition:

```python
"env": {"GITHUB_PERSONAL_ACCESS_TOKEN": os.environ.get("GITHUB_TOKEN")},
```

Yuki also needs Docker running on her machine for this example.